# Help desk intake script: "I can't save my attestation"

Use this script when someone reports a comment-related refusal on the Security posture page in claude.ai. An attestation is the value a member saves on a control by clicking **Attest**. Two messages look alike, and the displayed wording or language can vary, so ask about both content and timing.

**1. "When did the message appear?"**

- Only after clicking **Attest** in the dialog box, with nothing on the attestation beforehand: this points to "This control's attestation has a comment that this page no longer shows for your organization."
- Already on the attestation and in the dialog box, with **Attest** unavailable: this points to "This attestation may have a comment that couldn't be loaded."

**2. "Please read it to me."** The caller may say "accepted risk" and "reason" rather than "attestation" and "comment." Those are the same messages, worded for an accepted risk on an automatic control or an information-only control.

**3. Give the matching first step.**

| Message | First step |
| --- | --- |
| No longer shown for the organization | Contact the Anthropic account team, and do not retry the save or ask another member to |
| Couldn't be loaded | Reload the page and try again |

In both cases, tell the caller not to clear the attestation. Clearing deletes the comment for good.

**4. Expect two objections to the "couldn't be loaded" message.** "This attestation has no comment" does not rule it out, since the message shows on every attestation, with or without a comment. "I need a higher role" is also mistaken. Role makes no difference, and an Owner might get the message too.

The page can refuse saves for other causes with other messages, which this script does not handle.